**Can I use Security posture roles to gate Compliance API calls?**

*Experienced with RBAC elsewhere. Plan: limit Can view and Can manage to a small group so the Compliance API is locked down the same way. Sound?*

That plan won't restrict the API. When the Compliance API answers a call, it doesn't check any member's access to the claude.ai Security posture page. **Can view**, **Can manage**, and the owner-level roles determine whether a member can see that page, attest on it, clear attestations, or turn it off and on.

The page's state does affect the API. If an **Owner**, a **Primary owner**, or a member whose custom role has **Owner access** turns the page off, the Compliance API's Security posture endpoint returns 404 for your organization until the page is turned on.